Auto mode in Claude Code, as Anthropic's "The AI-native SDLC playbook" describes it, has the engineer approve the plan and then lets Claude apply each change without a per-edit prompt. The playbook says auto-accept becomes the default for routine work as guardrails mature. Those guardrails are a tuned CLAUDE.md (the project context file Claude reads each session), skills that encode policy, hooks that block unsafe actions, and a test suite Claude can run. Routine work means a tight spec.md, a small blast radius, and code the tests already cover.